The Vercel plugin for Claude Code takes care of two setup chores automatically: authenticating with the Vercel CLI (Vercel's command-line interface) and linking the project. Its marketplace listing on claude.com states that the plugin handles both, alongside its other features such as one-command production deployments, live log streaming with `--follow`, and environment variable management during project setup.